A developer at a coffee-roasting wholesaler hard-coded a rule: every Claude security sign-off expires three months after the meeting where it was agreed. Some expiries came out days wrong, and a few sign-offs never expired at all.

The sign-offs are attestations in Security posture, the claude.ai page that compares settings with Anthropic's recommended controls. The clock starts when someone saves the attestation, and the end date (`review_date`) falls 90 days after that save. The person saving can instead choose no end date, and the attestation then has none.

The rule needs two changes: count 90 days from the save, and allow for a missing end date. An attestation can also end earlier, when someone clears or changes it, when the current value of an automatic or information-only control changes, or, for an accepted risk on some automatic controls, when the check passes.